**Planning notes: a product-catalog pipeline on Claude Models on Google Cloud (Anthropic managed)**

An online retailer wants descriptions for thousands of products, generated from supplier PDFs and photos in several languages. These notes map each requirement to Messages API features available on Claude Models on Google Cloud (Anthropic managed), the Anthropic-run Claude API billed through Google Cloud.

| Requirement | Available feature |
|---|---|
| Read supplier documents and photos | PDF support, vision (images), Files API |
| Several languages | Multilingual support |
| Large volume | Batch processing |
| Size prompts | Token counting |
| Tie claims to supplier text | Citations, search results |
| Trace requests | OpenTelemetry (API tracing, SDK tracing), SDK middleware |

Custom and pre-built Agent Skills and data residency are also offered.

**Repeated style guide.** Every request shares the same long instructions, which makes prompt caching relevant. The team can choose automatic caching or explicit cache breakpoints, keep the default 5-minute duration or use the 1-hour duration, and consult cache diagnostics.

**Reasoning controls.** The offering includes adaptive, extended, interleaved and preserved thinking, and thinking can be turned off. Effort and fast mode are available. The team notes per-message effort, task budgets, progress updates and thinking titles as beta.

**Refused requests.** Classifier refusals and streaming refusals are supported. The fallback options, namely client-side fallback, server-side fallback and fallback credit, are beta. Enterprise Frontier Safeguards, with its customer traffic option and the Safety Cases API, is also beta and isn't part of this plan.

Before picking a model, the team checks each feature page's **Availability** section for model support.